Keeping fulfillment data secure and scoped to the merchant's own account is the benefit ShipBob claims for the way its Claude integration authorizes access. The mechanism it credits is OAuth. This security claim comes from ShipBob's listing in the Claude marketplace for the ShipBob connector, which lets Claude reach a merchant's orders, inventory, products and shipments.